Server-side fallback takes priority over client-side fallback wherever a developer has access to it. Both approaches get a refused Claude request answered by another model, but they differ in request count. The server-side version finishes in one request. The client-side version, a beta middleware in the Claude SDKs, needs two, since the SDK sends the request again after the refusal arrives.